**Somebody on my team insists every Helm install of an MCP tunnel needs a freshly generated CA. We already made one under "Your own CA". Are they right?**

They aren't. With the "Your own CA" option on a Claude Enterprise MCP tunnel, where you create the certificate authority (CA) and hand it to the stack's setup component, an existing CA can be reused when two conditions hold: it's active on the tunnel, and setup hasn't refused it. It must be a CA you created for this same option. Several clusters sharing one CA is the typical case. Take its `ca.crt` and `ca.key`, skip both generating a CA and adding it to the tunnel, and begin at creating the `tunnel-ca` Secret. Delete your working copy of `ca.key` when you're done.